**Three authentication errors in the Zoom Meeting SDK for Web, compared**

Errors 3704, 3710 and 3712 all concern an app's credentials, but they point to different problems. The descriptions below follow the Meeting SDK Web troubleshooting guide in the Zoom plugin, a partner-built Claude plugin in Anthropic's knowledge-work-plugins repository.

| Error | Message | Symptom | Where to look |
|---|---|---|---|
| 3704 | "API Key is invalid" | The SDK Key is rejected | The key's exact value in Zoom Marketplace |
| 3710 | "SDK Key is disabled" | A key that worked before now fails | Zoom Marketplace > Manage > Your Apps |
| 3712 | "Signature is invalid" | The join fails with a signature error | The secret, expiry, format and algorithm |

Error 3704 has three listed causes: a typo, a key that belongs to a different app type, or a key that has not been activated. The remedy is to confirm an exact match with the key shown in Marketplace.

Error 3710 means the app was deactivated in Marketplace. Re-enable it, or create a new app.

Error 3712 concerns the signature rather than the key, and it has four causes. The SDK Secret may be wrong, which can be verified under Zoom Marketplace > App > App Credentials. The signature may have expired, since the default expiration is 2 hours, and it then needs regenerating. On v5.0.0 and later, the appKey prefix may be missing. Finally, the algorithm may be something other than the required HS256.

```javascript
// WRONG (pre-5.0 format)
signature: "eyJhbGc..."

// CORRECT (5.0+ format)
signature: "appKey:sdkKey.eyJhbGc..."

// MUST use HS256
jwt.sign(payload, secret, { algorithm: 'HS256' });
```